**Q: What counts as a possible duplicate when Claude does month-end on a Xero ledger?**

For a Xero ledger, the month-end-prep skill in Anthropic's small-business plugin tells Claude to look among bills and invoices rather than bank lines. A pair qualifies when it has the same contact and the same total, falls within 5 days, and either both documents are unpaid or one has already been paid inside that window. The skill singles out the second situation: the "paid-once-about-to-be-paid-twice" case is the one it calls costly. Bank lines are the wrong place to look because a bill entered twice in Xero produces no bank line until one copy is paid.